For a month, a Claude Code agent drew on discussions in the design team's Slack channel, which is not its home channel. This week it stopped, and product manager Inês wants to learn whether someone took that access away.

An administrator can check through the Claude Compliance API. When a Claude Code agent's access to an additional Slack channel is revoked, the activity feed records a `ccr_agent_slack_access_scope_deleted` activity.

```
GET /v1/compliance/activities?activity_types[]=ccr_agent_slack_access_scope_deleted
```

Each entry has `agent_id` for the agent whose access was revoked, `slack_channel_id` for the channel it lost, and `slack_team_id` for the Slack workspace. The administrator matches these against the agent and the design channel. Entries with an empty `slack_channel_id` deserve a look too, because that value means the revoked grant covered the entire workspace.